The `intake/` folder of Anthropic's Clinical Trial Forecast skill holds the person's background, and the skill tells sub-agents in every step never to put anything from it into a search query or a fetched URL. Its reason is that a search query is text sent outside. The trial being forecast and its drug are treated as public and may be named freely, unless `asset.public` in `project.json` is false; then the sub-agent follows the confidentiality rule stated in its prompt.